The team behind a recipe assistant shows Claude's answer as it streams in, and their code glues the text pieces together to save the finished answer in a favorites list. That home-made assembly isn't needed with the SDK helper for message threads, a Claude API beta (header `message-threads-2026-08-12`) that keeps a conversation on the server for a short time so that later turns send only new messages. After a streamed turn, the finished response is available directly.

In three SDKs it comes from the stream object: `stream.get_final_message()` in Python, `stream.finalMessage()` in TypeScript and `stream.accumulated_message` in Ruby. In the other four it comes from the thread helper itself: `thread.LastMessage` in C#, `thread.LastMessage()` in Go, `thread.lastMessage()` in Java and `$thread->lastMessage()` in PHP. The recipe app can save that response object instead of its own concatenated string.